**`authorization_token` in preserved-thinking captures**

`authorization_token` is an MCP server's credential, carried in the body of a Claude API request that uses the MCP connector. When a captured request is replayed to diagnose preserved thinking, this token is sent as the harness (the application building the requests) sent it. The reason is that the connector's tools are part of what the check compares against a `thinking` block's `signature` on models such as Claude Fable 5.1. Capture with a test-scoped token and rotate it afterwards.